An app built on Zoom's Meeting SDK Web Client View can react when a user joins, leaves, is updated or is in the waiting room. Those four cases correspond to the event names `onUserJoin` (whose data carries `userId` and `userName`, among other fields), `onUserLeave`, `onUserUpdate` and `onUserIsInWaitingRoom`. In the Zoom plugin's Client View skill, each name is handed, with a callback, to `ZoomMtg.inMeetingServiceListener`.

```javascript
ZoomMtg.inMeetingServiceListener('onUserUpdate', (data) => {
  console.log('User updated:', data);
});

ZoomMtg.inMeetingServiceListener('onUserIsInWaitingRoom', (data) => {
  console.log('User in waiting room:', data);
});
```